Overnight, a parking garage's reservation bot went down with a traceback pointing at a bare `json.loads` call. The bot, written with the Anthropic Python SDK, had recently started receiving Claude's tool arguments unbuffered by setting `eager_input_streaming` to `True`.

That setting turns on fine-grained tool streaming, which does not guarantee that the joined fragments form valid JSON. The parse therefore needs one branch for failure and one for success. In this snippet, run on `content_block_stop`, `tool_inputs` maps each block's index to its accumulated `partial_json` text:

```python
raw_input = tool_inputs[event.index]
try:
    parsed = json.loads(raw_input)
except json.JSONDecodeError:
    print(f"Invalid tool input: {raw_input}")
else:
    print(f"Tool input: {parsed}")
```

Storing the text in `raw_input` first leaves it available to the `except` branch, which deals with the bad string. Code that uses `parsed` belongs under `else`, which executes only after a successful parse.